The search order of an eval-driven cost reduction for a Claude app is fixed, and each lever holds its position for a reason: running it later would corrupt or waste the steps placed in between. The order opens with Step 0, caching health. That check is carried out before anything else and is then repeated after every lever change, including each model or effort decision made further along.